Sofia, an account executive, wants help preparing for tomorrow's meetings from her calendar and recent email, but she doesn't want her rough notes appearing in front of the whole sales team. With Claude Tag, where she asks makes the difference. Claude Tag lets people work with Claude in a workspace's channels or in a direct message (DM). In a channel the work is open: everyone in that channel reads whatever Claude posts. In her DM, only Sofia sees what Claude sends. The DM is also where Claude can use the tools she has connected to her own account, such as her calendar, email or docs. So she sends the meeting-prep request in her DM with Claude, and uses the sales channel for work the team should see.